Up to half of what a model-graded eval really costs can be missing from its report if only the Claude app's own calls are counted. The grading calls are spend too. The `/claude-api build-eval` cost derivation takes the row's `model` × `usage` and adds a second term for the grader, but it can do so only when the row supplies the inputs. The runner provides them by writing `judge_model` and `judge_usage` on each `results.jsonl` row, and `cost_usd` then includes judge spend.